The `customer-inquiry-intake` skill in the Claude for Manufacturing plugin says that the RFQ-to-quote chain, which turns a customer's request for quote into a quote, does not run in one sitting. The skill's steps 1–6 happen on arrival. It then pauses while the customer's answers are pending, which the skill describes as often days and usually the longest single stretch in quote turnaround. The inquiry is treated as resumable state and not as one pass: answers re-enter at step 2, extraction, and the bid/no-bid recommendation is re-scored.